Among the prompting habits in Anthropic's "How to scale agentic coding across your engineering organization" is referencing previous work explicitly when a new request builds on an earlier step. The sample prompt reads: "Using the authentication middleware from earlier, now add role-based permissions." It names the component that already exists before stating the new task. The advice is aimed at developers working with agentic coding tools such as Claude Code, which handle multi-step tasks.